For its surreal mode, a bedtime story app sends `temperature` 1.6, and for its calm mode it sends `temperature` and `top_p` together. The developer wants to know what happens to these presets when the OpenAI SDK client is aimed at `claude-sonnet-4-6`.

Anthropic's OpenAI SDK compatibility layer, the route by which OpenAI client code reaches the Claude API, takes `temperature` from 0 to 1 inclusive. A higher value is capped, so 1.6 is treated as 1. The `top_p` value is passed through to the model. The calm preset needs a change, because a request that carries both `temperature` and `top_p` returns a 400 error, so one of the two has to go. Newer models are stricter. Claude 4.7 and later models and Claude Mythos Preview return a 400 error for a `temperature` below 1 or a `top_p` other than `0.99`, so both fields should be omitted there.